The CEO and the CFO must always be profiled when a company's leadership is researched, with two more from the C-suite, for example the COO or CTO; the stated total is 3-4 key executives. Background on each one comes from LinkedIn, the DEF 14A proxy filing and press interviews, and their tenure at the company is noted. These rules form Step 3 (Management Research) of company research in the initiating-coverage skill, part of Anthropic's GitHub repository anthropics/financial-services.